**Compliant and non-compliant differentiation in science: a comparison**

The `k12-lesson-differentiation` skill in anthropics/k12-teacher-skills gives Claude a science reference whose rules separate acceptable output from output that only looks differentiated. The table pairs the two for Rules R1, R2 and R3. CER refers to the explanation task in which students state a claim, cite evidence and say why it supports the claim.

| Area | Required | Ruled out |
|---|---|---|
| Documents (R1) | 1 integrated teacher-facing lesson plan plus 3 pure student-ready worksheets | 3 separate per-level lesson plans, or 3 documents that each mix teacher notes and student tasks |
| Scope (R2) | One phenomenon investigated by all tiers, with different supports | Removing a dimension, swapping investigation for a reading, or simplifying the phenomenon for below-level students |
| Engagement (R2) | Below-tier students take part in the investigation | A structured worksheet for Below while At and Above do open-ended investigations |
| Below-level explanation (R3) | A sentence support for constructing the CER | Providing the explanation itself |

R1 also shapes the inside of the teacher plan. It is a single document, organized by lesson phase, that a teacher can use instead of the original lesson or alongside it. Launch Phenomenon, Sensemaking Discussion and Synthesis involve the whole class together, so each is written once. Investigation and the explanation/CER task are independent work, so each shows all three tiers in stacked labeled blocks.

For the Below tier, R3 adds two scaffold duties ahead of the CER. Structured observation prompts or annotated diagrams help students make sense of their observations, and a guided data table or a partial model template to populate carries them from observation to a data representation.